A sponsor's program coordinator opens the output folder after a drafting run, finds several similarly named documents, and needs to know which single one to send to reviewers. The folder is the `waypoints/` directory of the clinical-trial-protocol-skill, found in the anthropics/life-sciences repository, where the skill stores the files each step produces.

The final deliverable of the full workflow is this markdown file:

```
waypoints/protocol_complete.md
```

It is produced in Step 5, which concatenates all the section files into the final protocol document. The file `waypoints/02_protocol_draft.md` is the draft from Step 4, and files such as `02_protocol_foundation.md` hold only some sections. If he exited at the menu after Step 4, he can resume with Step 5 anytime. The skill describes its protocol as preliminary, with no official FDA or IRB approval implied.